Knowing that a problem is beyond its ability takes judgment that a weaker Claude model lacks, so it makes a poor judge of when to escalate. An inexpensive signal of difficulty is needed instead. Escalation may also add little: Anthropic's flagship pairing, tested on a coding benchmark, gained about as much as raising effort on the executor, the cheaper model running the loop. An effort sweep and a solo price for the stronger model should therefore be in hand before adding an advisor.